**Q: A colleague told me the anthropics/healthcare protocol template keeps recording every adverse event for 30 days after a participant finishes. Is that what it says?**

Not for every event. The customizable example text in section 8.3.4 of the template, from Anthropic's clinical-trial-protocol skill, uses two windows. A designated role or named person records all reportable events with start dates any time after informed consent is obtained, until 7 days after the last day of study participation for non-serious adverse events (AEs) or 30 days for serious adverse events (SAEs). At each study visit, the investigator asks about AEs and SAEs since the last visit. Events are followed for outcome information until resolution or stabilization.